`scores.tsv` tracks every eval case across the rounds of a hill-climbing loop, in which a Claude-powered app is changed and rescored on a fixed eval. Its path within the working directory is `trajectory/scores.tsv`. Each round contributes a column, and the values are each case's mean on the primary metric. The file is derived output: the report builder generates it, and both the full and the lite version of the builder do so.